**Q: I figured the rate limiter in the Zoom plugin's high-volume example throws an error once I hit the limit. Do I need to catch that?**

There is no such error, because `take()` waits. The `TokenBucket(capacity, refillPerSec)` limiter in the Zoom plugin's distributed meeting fallback reference (anthropics/knowledge-work-plugins) counts permits called tokens, which are unrelated to access tokens. The bucket starts full at `capacity`.

```ts
async take() {
  while (true) {
    const now = Date.now();
    const elapsedSec = (now - this.lastRefill) / 1000;
    this.tokens = Math.min(this.capacity, this.tokens + elapsedSec * this.refillPerSec);
    this.lastRefill = now;
    if (this.tokens >= 1) {
      this.tokens -= 1;
      return;
    }
    await sleep(100);
  }
}
```

Each pass refills the bucket by elapsed seconds times `refillPerSec`, never above `capacity`. When at least one token is available, `take()` consumes it and returns. Otherwise it sleeps 100 ms and checks again.